To generate a first draft prompt for Claude in Google Colab, a developer can visit https://colab.research.google.com/github/anthropics/claude-cookbooks/blob/main/misc/metaprompt.ipynb. Reading the path from left to right shows where the file lives: on GitHub, in the `anthropics/claude-cookbooks` repository, on the `main` branch, inside the `misc` folder. The file that opens, `metaprompt.ipynb`, is the Claude Cookbook's prompt generator notebook, also known as the metaprompt recipe.